Exact text equality is how two of the static checks in a Workload Identity Federation rule on Claude Platform judge an incoming JWT. To require an intended recipient, the rule states a string that `aud` must contain, and if the token lists several recipients in an array, any one exact hit is sufficient. That matcher is `audience`. To require fixed string values on other claims at the top level of the token, the rule lists claim names with their required values, and each must be equal. That matcher is `claims`.